**Briefing: outputs, failures and permitted uses in a vendor AI review**

*Subject:* what the vendor-ai-review skill (ai-governance-legal plugin, Anthropic's claude-for-legal repository) has Claude examine about a vendor's model and its results.

**Changes to the model.** The review looks for any obligation to give notice of material changes and asks whether version pinning is available.

**Ownership and liability.** Three ownership points are checked: who owns AI-generated content, whether outputs are licensed back to the vendor, and whether there is an IP indemnity. On liability, the question is whether the vendor accepts any when the AI produces harmful, incorrect or infringing outputs, and what cap structure and carve-outs apply.

**Failures and oversight.** Incident notification concerns how and when the customer hears that the AI system has failed, been compromised or produced systematic errors affecting it. Human review rights cover the ability to require human review of outputs in specific cases and to appeal or dispute an AI decision. The audit check asks about any audit rights, naming SOC 2, third-party audits and bias testing results.

**Limits on the customer.** What the contract prohibits is to be compared with what the customer actually wants the tool for. Definitional terms deserve attention, since a phrase like "automated decision-making" could sweep in intended uses.

**Why a DPA is not enough.** The skill's AI addendum gap check applies when a vendor has a DPA but no AI-specific addendum. It holds that the DPA covers data protection obligations and leaves four matters unaddressed: training on customer data, model change notification, liability for AI outputs and incident notification for AI system failures. That gap is acceptable for a Standard tier use case and a blocker at Elevated or High tier. The recommendation is to request an AI addendum or, at minimum, negotiate AI-specific terms into the next renewal.